**Grouping by spreadsheet, document, and deck**

A brewery chain that uses both office suites wants a filter that shows Claude conversations by kind of file, such as all spreadsheet work together.

For Claude Enterprise organizations, the `product_surface` field on Compliance API local sessions names the host app:

| Group | Claude for Microsoft 365 | Claude Google add-ins |
| --- | --- | --- |
| Spreadsheets | `office_agents/excel` | `office_agents/google_sheets` |
| Documents | `office_agents/word` | `office_agents/google_docs` |
| Presentations | `office_agents/powerpoint` | `office_agents/google_slides` |
| Mail | `office_agents/outlook` | none |

The filter also needs an "app unknown" group for plain `office_agents`. That value means the app was not recorded, and the session could come from Claude for Microsoft 365 or from a Google add-in. Nothing else in the response identifies the product, so the filter should not assume Microsoft.